Atlassian Teamwork Graph CLI reaches beyond Atlassian's own products. Besides Jira issues, Confluence pages and Bitbucket pull requests, the Claude marketplace plugin connects Claude Code to the third-party data sources that a user has connected. Its listing gives Google Drive, Slack, GitHub and Salesforce as examples of those third-party sources.